A developer at a small logistics firm comes in one morning to find that the tool summarizing shipping notes has stopped working. Nobody has touched the code in weeks, yet every call to the language model comes back as an error. She opens the configuration and sees which model the tool asks for:

```
claude-opus-4-1-20250805
```

That string is the model ID, the identifier a request uses to name a model, for Claude Opus 4.1. On Aug 5, 2026, Anthropic announced that Claude Opus 4.1 was retired and that requests to `claude-opus-4-1-20250805` on the Claude API now return an error. Her code did not change, but the model it names was withdrawn. A developer facing the same failure can check whether the application's requests to the Claude API still carry this ID.